Each Monday, operations manager Beatriz rebuilds the same status presentation by hand, and she would like it refreshed automatically on a timer. Scheduled tasks in Claude Desktop on third-party (3P) fit: from version 19.56994.0, Claude can create and change designs and decks in runs of scheduled tasks, provided an administrator has turned on Design and Slides.

Beatriz uses **Manual** mode and wonders whether approvals will get in the way. In those versions, Claude can create and save designs and decks without asking in a chat or in a scheduled run in the Claude tab. It still asks before some changes, such as uploading an image or a font, and before adding a file directly from one of her folders. A weekly deck that needs a new photo will therefore still call for her approval.